**One Agent SDK telemetry switch that implies consent to the other three**

Prompt text, tool input details, and tool output each have their own opt-in variable in Claude Agent SDK telemetry: `OTEL_LOG_USER_PROMPTS`, `OTEL_LOG_TOOL_DETAILS`, and `OTEL_LOG_TOOL_CONTENT`. A fourth option exports raw Messages API bodies, which may hold a whole conversation history with only the extended-thinking content redacted. Turning it on counts as agreeing to expose whatever those three would show. A pipeline therefore needs approval for all such data before receiving the output of that fourth variable, `OTEL_LOG_RAW_API_BODIES`.